Month after month, the file count in a storage bucket stays roughly flat, even though a travel itinerary planner keeps sending requests to Claude. Its developer can't find any deletion code and wonders what is removing the encrypted files.

The bucket is a Google Cloud Storage bucket used as customer-owned storage for Enterprise Frontier Safeguards (EFS), which is in beta. The files are Sealed Safety Data: prompts, responses, and model reasoning, encrypted in Anthropic's format for automated safety monitoring. On Google Cloud Storage, the bucket's own lifecycle rules handle cleanup. They delete each object of Sealed Safety Data after it's 28 days old, then permanently remove it at least a day later. To understand the disappearing files, the developer should look at the lifecycle rules on the bucket itself.